An AI agent finishes filling in the Claude API skill's eval runner scaffold, launches it for the first time, and sees it exit with status 2. Nothing is broken. The harness-integrity gate in `runner-scaffold.mjs` holds the run until a person approves the harness, and the agent must leave that step to the user rather than clearing it itself. The user's approval takes the form of running the script once with `--approve-harness`.